**Re-entering instructions will not make them appear**

Asking a member to retype their claude.ai or Cowork instructions does not always bring them into the Claude Compliance API's user preferences results (beta, Claude Enterprise organizations only). For some members, the plain list keeps skipping them, and the `include_unset=true` list keeps showing `null` for `conversation_preferences` and for `cowork_global_instructions`, whatever they save. The endpoint handles them as though they had written nothing. These are members with withheld instructions, such as someone who missed the deadline on a domain claim.